**Who holds retained requests when a customer skips EFS on Bedrock?**

*I'm fairly new to this. We serve Claude to our customers through Amazon Bedrock, and a few of them won't use Enterprise Frontier Safeguards. If their requests get retained, do those land in the S3 bucket we set up for EFS projects?*

They don't. For an end customer without Enterprise Frontier Safeguards (EFS), Amazon stores any retained requests, and Amazon also reviews them. Customer-controlled storage for retained prompts and responses is what EFS provides, and on Bedrock the bucket and key are saved on an EFS end customer's project. End customers without EFS send requests with no project.

The same arrangement applies once you turn EFS off for an end customer who leaves it or loses approval: Amazon stores and reviews their retained requests.